When a comment reading "Claude Code is reviewing this pull request..." appears on a pull request, it is the first of four expected stages. Progress checkboxes are added to that comment while Claude works, detailed review feedback with inline annotations comes next, and at the end the comment changes to "Completed". This sequence is the expected output that Claude Code Action's `docs/solutions.md` guide gives for a review configured with `track_progress: true`.